A content block of type `document` carries a PDF in a Messages API request to Claude. Its `source` field can take three forms: a URL, base64-encoded data, or a `file_id` from the Files API. The URL form looks like this:

```python
{
    "type": "document",
    "source": {"type": "url", "url": "https://example.com/report.pdf"},
}
```

Not every form is available everywhere, because the platform determines which kinds can be used. Among the available kinds, the choice depends on the PDF's location, its size, and how frequently it is used.